Claude Tag is a Claude Code integration that runs `@Claude` as your organization's shared identity. The access that this identity has is configured by admins. Claude Tag is used for shared team access, and that use applies to organizations on Team and Enterprise plans.